**Matching eight results to eight calls of the same tool**

The tool name alone cannot say which output answers which request when Claude calls one tool several times in a response. In a Claude Cookbook run from November 24, 2025, claude-sonnet-4-6 called `get_expenses` eight times, and each `tool_use` block got its own `toolu_` identifier: `toolu_01Wu8LLTT2sKTTqpVwGT65Lj` for ENG001 and `toolu_01KzjQ5mQJa9ocWjCGzYkD9F` for ENG002. The Python application sends all outputs back to the Claude API in one user message, with each `tool_result` naming its call in `tool_use_id`. Below, `content` holds the output for ENG001:

```python
tool_results.append({
    "type": "tool_result",
    "tool_use_id": "toolu_01Wu8LLTT2sKTTqpVwGT65Lj",
    "content": content,
})
messages.append({"role": "user", "content": tool_results})
```